Two friends compare notes after a week of paying for quicker Claude Code replies. Noor, a hobbyist on Pro, wants to see what it cost her. Ben, on his employer's Team plan, wants to see his own share.

Both used fast mode, the `/fast` setting billed through usage credits, which allow billing beyond a plan's included usage.

On Pro, Max and Ultra, you pay from your own credits. Noor opens **Settings > Usage** on claude.ai and reads the **Usage credits** section, which shows what she has spent in credits this month. Fast mode is included in that figure but isn't broken out separately.

On Team and Enterprise, the organization pays from its usage credits. Ben runs `/usage` in Claude Code to see his own usage-credits spend.